Some products run Claude for outside users who never prompt the model for open-ended responses. A company with such a product is still free to apply, and its application takes in the product together with internal use. Setup then relies on a single user profile shared across the entire application. The product qualifies for this treatment because it is not a promptable offering (a product in which outsiders prompt the model and receive open-ended replies). The program in question is Enterprise Frontier Safeguards (EFS), currently in beta.